**`claude remote-control --settings <file>`**

The `--settings <file>` option of `claude remote-control` applies one settings file to every session that the command starts. Claude Code 2.1.321 added it on November 9, 2026. The option carries a condition about edits: if the file changes, no new session starts until `claude remote-control` is restarted.

```
claude remote-control --settings <file>
```